**Q: New to this. Can I see how many files people attach to prompts in Claude for Word or Excel, and how big they are?**

Yes. When Claude for M365 sends traces to your custom OpenTelemetry collector, the root span of each user turn, `agent.query`, summarizes that turn's attachments:

- `file.upload.count`: files attached to the turn.
- `file.upload.image_count`: those with MIME type `image/*`.
- `file.upload.document_count`: those classed as documents, such as PDFs.
- `file.upload.other_count`: all the remaining files.
- `file.upload.total_bytes`: total uploaded bytes.

Each attached file also produces a separate `file.upload` root span with its own trace ID, which you correlate to a turn by `session.id` and timestamp.